Workshop W5 at Code with Claude 2026, called StockPilot, has its materials in the GitHub repository anthropics/cwc-workshops, published by Anthropic with a notice that they are unmaintained and closed to contributions. Among those materials are the instructions for choosing a supplier for a product. They live in a SKILL.md file inside the directory `agent-decomposition/.claude/skills/supplier-selection/`, and the skill they define is named `supplier-selection`.